Desktop caches the UI resources of MCP apps, meaning the HTML a host loads into a widget's iframe. As a result, edited HTML may not appear after a change. The `build-mcp-app` skill in Anthropic's `mcp-server-dev` plugin says the fix is to quit the app fully with ⌘Q and relaunch it. Merely closing the window does not bring in the edited HTML.